Coverage in the Claude Enterprise Analytics API depends on the type of data and the type of Enterprise plan. Every Enterprise plan has engagement and adoption data. The cost and usage endpoints, which report per-user and organization-level token usage and cost over time, apply to usage-based Enterprise plans. For seat-based Enterprise plans, those endpoints reflect usage credits only.